**Eight failures from a single change**

Imagine a conversation with Claude Haiku 5.5 in which the client modifies one early turn and then sends eight more requests that replay the same reasoning. Each of those eight requests trips over the identical outdated block, although the harness made only one edit. Every `thinking` block downstream of the edit became invalid at once under the Claude API's preserved-thinking check. Adding up failed requests would report the problem many times over, which is why a per-request count overstates it.